**Making the organization sign-in mandatory in Claude Code**

Because the Enterprise Admin Console can't require the sign-in by itself, making it mandatory takes managed settings on developers' computers. The administrator enables sign-in from Claude Code before deploying anything. An organization that removed its managed settings then deploys a single small file, the only one it still deploys, while one that kept them adds three keys to them. Computers that also run Claude Desktop on the organization's provider must not receive the last two keys shown here:

```json
{
  "forceLoginOrgUUID": "xxxxxxxx-xxxx-xxxx-xxxx-xxxxxxxxxxxx",
  "enforceAnthropicSignIn": true,
  "requiredMinimumVersion": "2.1.336"
}
```